**Briefing: reported results from Circleback's use of Claude**

*Subject.* Circleback is a Claude-powered meeting intelligence platform, profiled by Anthropic as a Claude Platform customer. Its purpose is to transform conversations into structured, actionable insights that save time and break down information silos.

*Headline outcomes.* Anthropic's case study lists three things Circleback does or has achieved with Claude:

- It saves customers hours each day and gives them peace of mind.
- It lets companies swap siloed tools for a shared source of truth.
- Its overall quality and ease of use were recognized as a top pick by TIME.

*Time savings.* Customers reported hours saved every day, which they redirected toward higher-impact work. Co-founder Kevin Jacyna explained: "We're giving customers time back for high-leverage tasks, giving them peace of mind knowing that details from calls can be easily found and referenced."

*Adoption pattern.* According to the case study, companies were rolling Circleback out across their whole organizations. In doing so they replaced specialized tools that create information silos, and the resulting shared source of truth improved collaboration between departments.

*Reach.* Circleback's functionality is available across all major meeting platforms, among them Zoom, Google Meet and Slack huddles. It also extends to meetings held in person and captured on mobile apps.